Access requests for Enterprise Frontier Safeguards (EFS) aren't needed on Claude Platform on AWS or Claude Models on Google Cloud (Anthropic managed), provided the company is an approved company. The exemption depends on that approval. Such a company begins with an admin accepting the terms through the Verification Portal. It then asks its Anthropic account team for the remaining steps and starts them only after the team confirms that the organization can offer EFS to customers.